Noor's inventory script looks for Claude data at `%LOCALAPPDATA%\Claude-3p\`. It finds the folder on some Windows 10 desktops at her university but not on others that are used daily.

With the MSIX installer, on Windows versions before Windows 11 (build 22000), Claude Desktop on third-party (3P) can keep its application-data directory here:

```
%LOCALAPPDATA%\Packages\Claude_pzs8sxrjxfjjc\LocalCache\Local\Claude-3p\
```

In Claude Desktop 7.37095.0 or later, on Windows 10 version 21H2 or later and on Windows Server 2022, the app creates the directory at `%LOCALAPPDATA%\Claude-3p\` for a user who has no data yet. This doesn't apply to the Microsoft Store package, and it doesn't happen if endpoint security software blocks the program that creates the directory. Data that is already in the `Packages` folder stays there, so Noor's script should check both paths.